Because a browser download runs in the background, its beginning and its end often land on different tool results, and something must tie them together. The browser use tool (`browser_toolset_20260801`) in the Claude API splits the lifecycle into `download_started`, `download_completed` and `download_failed` events. Your executor lists each one in the `state_changes` array of a `browser_state` block, on the result of the call during which it happened. The link across results is an identifier you assign, `download_id`.